Every night, a cron job at a construction-estimating company condenses long project chats, and bids discussed during the day can overflow before it runs. The estimator bot runs Claude Mythos 5.2 on Microsoft Foundry (hosted on Anthropic).

Threshold compaction removes the job, because the Messages API summarizes older turns inside an ordinary request when a token threshold is reached. It is in beta on this deployment for Claude Fable 5.2, Claude Fable 5.1, Claude Fable 5, Claude Mythos 5.2, Claude Mythos 5.1, Claude Mythos 5, Claude Opus 5.6, 5.5, 5, 4.8, 4.7 and 4.6, Claude Sonnet 5.6, 5.5, 5 and 4.6, and Claude Haiku 5.5. Claude Models on Google Cloud (Google managed) has an identical list.

Opting in takes the `compact-2026-01-12` beta header plus a `compact_20260112` edit in `context_management.edits`.